Putting pressure on the newest, least-tested rule was one aim of the stress-test file selection in run1-toml, the first dogfood of Anthropic's code-migration kit, carried out on the Python library toml 0.10.2. That rule was amendment A1, covering the InlineTableDict sentinel. Because the sentinel sits at line 227 of encoder.py, translating that file would exercise A1, and this counted in favor of picking encoder.py.